A developer building a Zoom API integration may need permission validation middleware and role-based access control in their own backend. Examples of how to structure that logic appear in a reference called Authorization Patterns, which says plainly that it describes patterns for your application and does not describe how Zoom handles authorization internally. The reference ships with the partner-built Zoom plugin for Claude, found in the anthropics/knowledge-work-plugins repository on GitHub, at the path `skills/general/references/authorization-patterns.md` within the plugin.